**Does "not supported with self-hosted sandboxes" apply to your own server?**

A developer who runs a self-hosted Claude Managed Agents server may want agent commands to call a service without the real secret entering the sandbox, and may read in the hosted guides that this isn't supported with self-hosted sandboxes. The statement describes Anthropic's hosted service. On a self-hosted server the feature works once you turn on the egress gateway, the `cma-egress` proxy that puts the real value into requests in place of the sandbox's placeholder. The feature is the environment variable credential, and the server accepts one only while the gateway is on.